**The client side of an MCP project in Python**

The Model Context Protocol (MCP) divides work between two roles. An MCP server offers functionality, such as tools that can be executed. An MCP client is the piece that allows an application to communicate with that server and use what it offers. The client serves as a bridge: application code talks to the client, and the client deals with the server, so the low-level details of the connection stay out of the application.

A developer normally builds only one of these roles. A project implements an MCP client or an MCP server, and doing both is the exception. The Claude Academy course on Claude with Google Cloud's Vertex AI includes both in a single Python project, but it does so purely to demonstrate how the two sides work together.

In that course project, the client code lives in `mcp_client.py` and has two main components:

- **Client Session.** This is the actual connection to the MCP server. It comes from the MCP Python SDK.
- **MCP Client.** This is a custom class, written by the developer, whose purpose is to make the session easier to use.

The custom class exists largely because of resource handling. Once an application has finished with a client session from the MCP Python SDK, the session's resources need to be cleaned up. Wrapping the session in the custom class puts connection management and cleanup in one place, where they happen automatically. The rest of the codebase then reaches the server's functionality through the class instead of managing the session itself.